# Two checks on bounding boxes: script versus visual inspection

For PDF forms without fillable fields, the PDF skill in the research-agent demo (anthropics/claude-agent-sdk-demos) stores label and entry rectangles, called bounding boxes, in `fields.json`. Step 3 of its FORMS.md requires two kinds of validation, and they test different things.

**The automated intersection check** comes first and works on the JSON file:

```
python scripts/check_bounding_boxes.py <JSON file>
```

It verifies two properties: that no bounding boxes intersect, and that entry boxes are tall enough. Errors are handled by reanalyzing the relevant fields, adjusting the boxes and iterating until none remain.

**The manual image inspection** works on validation images, one for each page, made by running this command from the directory containing FORMS.md:

```
python scripts/create_validation_image.py <page_number> <path_to_fields.json> <input_image_path> <output_image_path>
```

On these images, the places where text should be entered appear in red rectangles and label text is covered by blue rectangles. FORMS.md marks this check as critical and tells Claude: "Do not proceed without visually inspecting validation images". The criteria are that red rectangles must cover only input areas and must not contain any text, and that blue rectangles should contain label text. Checkboxes have their own pair of criteria: the red rectangle must be centered on the checkbox square, and the blue one should cover the checkbox's text label.

| | Automated check | Manual inspection |
|---|---|---|
| Examines | `fields.json` | Validation images |
| Looks for | Intersections, entry box height | What each red or blue rectangle covers |
| On a problem | Reanalyze, adjust, iterate | Fix `fields.json`, regenerate images, verify again |
| Ends when | No errors remain | Bounding boxes are fully accurate |